**`workspace:developer` and the other ways into Managed Agents resources**

`workspace:developer` is the only scope that lets a federation profile's rule manage Claude Managed Agents resources, such as `anthropic_beta_agent`, through the Anthropic Terraform provider on the Claude API. Two other credentials also work: a login that holds the default scopes, and a Developer API key scoped to a workspace. Signing in with `--scope org:admin` replaces the default scopes, so that login no longer has what these resources need. Admin API keys aren't accepted.